One Claude Messages API call with server-side tools can run many tool iterations, and those iterations can cache from one to the next. The Claude Cookbook's Python agentic search harness achieves that with a single marker on the user message's text block, which enables prompt caching across the entire request. The marker is `cache_control` with the type `ephemeral`.

```python
{
    "type": "text",
    "text": prompt,  # the question, wrapped in the harness's template
    "cache_control": {"type": "ephemeral"},
}
```